A 10pm Slack message asking for an urgent fix can get a first responder right away when Claude sits in the incident channel under its own identity. Team members steer the response in the thread, whose history supports auditing. Through MCP, Claude checks that the affected metric has returned to baseline and says so in the thread, then records the post-mortem in a version-controlled lessons file for later investigations. Anthropic's AI-native SDLC playbook describes this on-call pattern using Claude Tag, which was available in Slack when the playbook appeared on August 21, 2026.